A platform engineer wanted something automatic to step in whenever Claude Code asked for permission to act. He attached an agent to that moment, and after an update he saw an error message where his automation used to run.

He had configured an agent-type hook on the `PermissionRequest` event. Claude Code 2.1.280 changed `PermissionRequest` hooks so that an agent-type hook no longer runs there. The changelog's reason is that the hook's answer "could never allow or deny the request". In place of running it, Claude Code shows an error that points to command or http hooks. The engineer's path forward is to rewrite the check as one of those two hook types and keep it on `PermissionRequest`.